**When a save that goes through is the worse result**

A second click on **Attest** that succeeds can cost you a comment you never got to read. claude.ai's Security posture page does not refuse every repeat attempt, and an accepted one can delete the hidden comment with no preview. That is the risk behind "This control's attestation has a comment that this page no longer shows for your organization." Reloading will not lift it, and asking a colleague or an Owner to try is no solution, as the refusal can cover all members able to attest.